**I saved a new allowed organization in the admin console, so all our Claude Desktop installs have it now, right?**

Not necessarily. Saving in the Enterprise Admin Console doesn't update every device at that moment. A device gets a change to the **Allowed organizations** list when a user next uses Claude Desktop on that device while signed in to your organization. The same rule covers changes to the **Block other accounts after a member signs in** switch, the setting that keeps personal accounts and other organizations' accounts out of the app.

A laptop that nobody has used since your edit therefore doesn't have the change yet. Neither does a device where a blocked account is the one signed in.